**`configs` entries: name, enabled, policy**

`configs` lists per-tool settings in the Claude Managed Agents (beta) agent toolset. For least privilege, each needed tool gets `"name"`, `"enabled": True` and a `"permission_policy"`, while `default_config` (`defaultConfig` in Java and PHP, `DefaultConfig` in C# and Go) switches everything else off. In Python:

```python
{
    "type": "agent_toolset_20260401",
    "default_config": {
        "enabled": False,
        "permission_policy": {"type": "always_ask"},
    },
    "configs": [
        {"name": "read", "enabled": True, "permission_policy": {"type": "always_allow"}},
    ],
}
```

The `always_ask` policy in `default_config` applies to any tool that is enabled later with no policy of its own.